**Our Claude eval has grown to hundreds of cases. I used to have a strong model look for debatable labels. Is there a bigger version of that habit?**

Yes. The eval health checklist for Claude Platform calls it the tier-3 auditor. It is the scaled-up form of what you already do: a strong model reviews the eval's cases, rubric and graded transcripts for labels that a reasonable person would dispute.

The name comes from the checklist's three tiers for auditing a case set too large to read inline. Tier 1 is a script that runs programmatic checks over every case, such as duplicate rate and label balance. Tier 2 is a close read of twenty to fifty sampled cases.